An administrator at a logistics firm has a gateway that can't yet handle requests for the model provider's safety review, and turns in the Claude tab keep failing for staff in **Manual** mode. She wants those requests to stop until the gateway is fixed.

The control for this is **Server-side Auto mode checks**. In Claude Desktop 19.28495.1 or later on an LLM gateway, Claude tab sessions in **Manual** mode ask the provider for the review, and turning this setting off ends those requests. She sets `inferenceGatewayAutoModeServerChecks` to `false`, and the change takes effect once each user quits and reopens Claude Desktop. Setting `autoModeEnabled` to `false` wouldn't stop them.

The change has a cost: shell commands in **Manual** mode then run with no review and, by default, no approval prompt, as in earlier versions. Devices with the setting off can also show approval requests and refusals in Auto mode after the built-in safety check ends.